**Q: So I've got my Zoom bot initialized and authenticated on Linux, which took me a while, and now I just need it to actually show up in a meeting. What do I pass to get it in?**

Build a `JoinParam` and hand it to the meeting service. The Meeting SDK Linux guide in the Zoom plugin (Anthropic's knowledge-work-plugins repository) sets `userType` to `SDK_UT_WITHOUT_LOGIN` and fills the meeting number, display name and password in `join_param.param.withoutloginuserJoin`:

```cpp
JoinParam join_param;
join_param.userType = SDK_UT_WITHOUT_LOGIN;
auto& params = join_param.param.withoutloginuserJoin;
params.meetingNumber = meeting_number;
params.userName = "Transcription Bot";
params.psw = meeting_password;

meeting_service->Join(join_param);
```

One warning comes with this step: the guide says to check your SDK version for the exact field names before relying on them.